**How to show MCP tools in a client's user interface**

These steps apply to a client built on the Model Context Protocol (MCP) 2026-07-28 schema that presents a server's tools to people.

1. **Fetch the definitions.** Send a `tools/list` request and read the `tools` array of the result. Each entry is a `Tool`, the definition of something the client can call.

2. **Choose the label.** Use `title` when it exists. If it is missing, use `annotations.title`. Use `name` only when both are absent. Elsewhere in MCP, a missing `title` falls back directly to `name`, but `Tool` is the exception, so label logic written for the general rule needs this middle step. The order reflects the purpose of the fields: `title` is written for end users, including those unfamiliar with domain terms, whereas `name` is a programmatic or logical identifier. Everything in `annotations`, its `title` included, is a hint that is not guaranteed to describe the tool faithfully.

3. **Render icons if the client supports them.** The optional `icons` field holds a set of sized icons for display:

```json
"icons": [
  {
    "src": "https://example.com/weather-icon.png",
    "mimeType": "image/png",
    "sizes": ["48x48"]
  }
]
```

A client that renders icons MUST handle `image/png` and `image/jpeg` (along with `image/jpg`). It SHOULD also handle `image/webp` and `image/svg+xml`. SVG scales well but requires security precautions.

4. **Check the fallbacks.** Try three definitions of the same tool: one with `title`, one with only `annotations.title`, and one with neither. For a tool named `get_weather`, the string `get_weather` should appear as the label only in the third case.